`ce-user-management` is a request header that the group and custom role endpoints of Anthropic's Admin API no longer need:

```
ce-user-management
```

Anthropic's changelog reported the change when Enterprise user management moved out of beta and became a stable API. The same announcement took the Files API and the Skills API out of beta as well.